Citations marked `[web search — verify]` or `[model knowledge — verify]` are to be checked first because, the skill holds, they carry higher fabrication risk. Research-connector citations are labeled `[Westlaw]`, `[CourtListener]` or with the MCP tool name, and `[user provided]` marks those drawn from the virtual data room (VDR), deal-team memos or outside-counsel feedback. A VDR path, Bates number or filename stays in its native form. Stripping or collapsing these tags is forbidden under the source attribution rule of diligence-issue-extraction, in the corporate-legal plugin of Anthropic's claude-for-legal repository.